**One list turns into three**

Weekly digests for a podcast community are assembled by an agent running Claude Opus 5.6, which posts them to the forum with a tool. Each bullet names an episode and closes with a listener quote. On the forum, the quotes sit flush left, apart from their bullets, and the list breaks into pieces.

Claude Opus 5.6 can leave a quote or code block unindented when it ends a bullet, and that splits the list. Anthropic's testing saw the behavior most often in messages that the model wrote through a tool, which matches this setup. If the symptom appears, one sentence in the system prompt addresses it:

```text
When a quote or code block belongs to a bullet, indent it under that bullet so the list stays one list.
```

With that sentence in place, lists stopped splitting in Anthropic's testing.